**Our MCP server sees an `actor_sub` claim in tokens from self-hosted Claude Managed Agents. Can I treat it as proof that this user approved the tool call?**

No. Neither `actor_sub` nor its companion `actor_iss` says anything about approval. They identify who started the session:

* `actor_sub` holds the subject of the caller that created the session.
* `actor_iss` holds the `issuer_url` of the `auth.issuers` entry, meaning the OpenID Connect issuer, through which that caller signed in.

Whether the server puts these claims into a tool call's token depends on `agent_identity.actor.enabled` (`CMA_AGENT_IDENTITY__ACTOR__ENABLED`), which is `true` by default. One exception applies: if the issuer entry's `subject_claim` is something other than `sub` or `oid` and its `stable_subject` is `false`, agent tokens leave out both claims.